# Choosing between web search and web fetch by cost

The Claude API offers two server-side tools for bringing web content into a conversation, and they are billed differently. The choice affects both the per-use fee and the token bill.

**Web search** carries a usage fee. On the Claude API it costs $10 USD per 1,000 searches, and the content that a search generates is charged at standard token prices on top of that. The fee is counted per search: one search is one use, whether it returns a few results or many. A search that fails with an error is not billed.

**Web fetch** has no usage fee. You pay standard token costs for the fetched content that enters the conversation context, and nothing more. Its cost therefore depends on the size of what Claude retrieves:

| Content | Size | Approximate tokens |
| --- | --- | --- |
| Average webpage | 10 kB | 2,500 |
| Large documentation page | 100 kB | 25,000 |
| Research paper PDF | 500 kB | 125,000 |

Three questions help when budgeting:

1. How many searches will the application run? Multiply by $10 per 1,000, so 20,000 successful searches come to $200 before tokens.
2. How large are the documents that it fetches? One 500 kB PDF uses about as many tokens as fifty average webpages.
3. Could Claude fetch something unexpectedly large? If so, set the web fetch tool's `max_content_tokens` parameter, which limits fetched content. Choose the limit from your use case and your budget.

For web search, estimate both the number of searches and the tokens. For web fetch, the estimate consists of tokens alone.